**MCP connector**

The MCP connector is a Claude Platform feature that links Claude to remote MCP servers, which are servers that offer tools. Once connected, Claude can call the tools those servers provide. The developer does not have to run an MCP client of their own to make this work.